**If nobody has posted in a channel lately, channel-digest in the Slack plugin just drops it from the digest, doesn't it?**

It doesn't. The channel-digest command of the partner-built Slack plugin in the anthropics/knowledge-work-plugins repository, which summarizes recent activity across several Slack channels, has a specific instruction for this case. When a channel has no recent activity, Claude is told to note that the channel has been quiet. It is also told to mention when the last message was posted, on the condition that this information is visible. A reader therefore learns that the channel was checked and found inactive, and gets the time of the last post when Claude can see it.